**Q: How long does Claude Enterprise keep our chats? Can I set it to keep nothing, or maybe a week?**

Neither is possible with the retention setting. Retention is how long conversation content is kept before deletion. Left at the default, content is kept indefinitely until your organization or its members delete it. If you set a custom retention window, content is deleted automatically on your schedule, but the shortest window is 30 days and this setting has no zero-retention option.

Data reached through the Compliance API follows its own retention model. The activity feed and remote session transcripts, for example, are kept six years regardless of the window you choose.